**We're going back to managing one channel by hand. What are the Terraform steps?**

Terraform turned out to be overkill for a small Slack channel of ours. We want it to stay in Claude Tag, Bundles and all.

**Answer:** Three steps cover it:

1. Swap the channel's `anthropic_beta_claude_tag_slack_channel` resource block for a `removed` block that sets `destroy = false` in its `lifecycle` block.
2. Do the same for every `anthropic_beta_claude_tag_bundle_target` resource that the channel has. Each one attaches a Claude Tag Bundle, and destroying it detaches the Bundle.
3. Run `terraform apply`.

Avoid destroying the channel resource, which would permanently delete the channel's settings, sessions, memory, and other Claude Tag data. The provider's Claude Tag resources call the Claude Tag API, which is in beta and open to Claude Enterprise organizations only.